A drone-survey planner on Claude Opus 5.5 has a map-tile tool whose description includes a short-lived access token, refreshed every so often. No tool is ever added or removed, yet earlier reasoning stops verifying, and the diff script `prefix_diff.py` prints `tools: X description changed at char N`.

That line identifies `tool_schema_changed`, a preserved-thinking break on the Claude API. A replayed `thinking` block is checked against the conversation that came before it, and a tool whose name stayed the same while its description or schema text moved counts as an edit. Text built from templates or state is the usual cause: a date, a refreshed token, a live listing or a version.

Freeze each tool's definition for the life of the conversation. Store the definitions as they were sent in the first request, and replay that stored copy instead of rebuilding it.